Athena Intelligence, a startup offering an AI-native workspace paired with an autonomous agent, relies on Claude as its core intelligence layer. Anthropic's case study on the company says this holds across every major Athena workflow. The same case study states that Claude powers the vast majority of the autonomous work done on the Athena platform.